A bakery owner has built a simple ordering page in Claude and wants her business partner to open it on his phone tonight. She has never hosted a website.

Vercel's Deploy to Vercel skill, available for Claude Code and Claude Desktop, handles this step. With her work in Claude, she says "I want this on the web" and instantly gets back a shareable link. She can claim the deployment into her own Vercel account later, or discover that Vercel is the hosting provider underneath and sign up to do more. According to Andrew Qu, Vercel's Chief of Software, people using any deployment provider before the skill moved quickly from idea to prototype or design, then spent a lot of time downloading a zip, signing up for a new account and figuring out how to deploy.